**Design note: confirmation rules for Microsoft 365 write tools on Team and Enterprise plans**

This note is for admins of Claude's Microsoft 365 connector with work or school accounts. Write tools are the tools that send or change things.

**Baseline.** In chat and Cowork, outside "Automatically approve" mode, Claude by default asks the user to confirm each time it sends or forwards an email, sends a Teams message, sets an automatic reply, or creates, changes, deletes or responds to a calendar event. Users on Free, Pro, Max and Ultra plans can choose Always allow for any of these tools to end the prompts. Team and Enterprise plans are stricter.

**When Team and Enterprise users can opt out.** Claude asks each time unless one of two conditions holds:

- The admin set that tool to Always allow on or after November 9, 2026.
- The organization added the connector for the first time after November 9, 2026.

In either case, a user can choose Always allow for the tool if the admin allows it. A user's earlier Always allow choice can take effect right away, so prompts may stop immediately. Organizations that have enabled HIPAA get neither exception.

**Consequence for unattended work.** An admin setting of Always allow reaches further than chat prompts. Claude may use that tool without asking anyone first in "Automatically approve" mode and in some scheduled tasks, such as a cloud scheduled task set to "Automatically approve" or a Claude Code routine.

**Default-blocked tools.** On or after December 9, 2026, write tools still blocked by default will be turned on and set to Needs approval. Tools that the admin has set to Blocked are excluded, as is a connector that is set to Blocked as a whole.